Sofia, a data analyst, has Claude generate reports in the Code tab of Claude Desktop. Each time, she copies the file path out of the reply, hunts for the file in a folder and opens it in another program.

She can click the link in Claude's reply instead. In a local session on her own machine, a link to an HTML, PDF or video file opens that file in the Browser pane, the browser built into Desktop.

Some of her projects run on a lab server through an SSH session, and a colleague on Windows works in WSL sessions. In those two session types, HTML is the file type that can be previewed: clicking a link to an HTML file in Claude's reply shows a preview of it in the Browser pane.